**Q: If I leave `audience` out of my federation rule in the Anthropic Terraform provider, the token's audience just isn't checked, right?**

That's mistaken. When `match.audience` is omitted from an `anthropic_federation_rule` resource, the JWT's `aud` claim must still equal Anthropic's expected audience for the issuer. Leaving the attribute out keeps the default check in place, and setting it overrides that default with your own value.

The comparison is an exact match against `aud`. If the token carries `aud` as an array, a match on any element is enough. Also note that `audience` can't be the only thing in `match`: the rule still needs at least one of `subject_prefix` (not a wildcard-only value like `*`), `claims` or `condition`.